A streaming Messages API client that tracked thinking costs had to wait for the final `message_delta` event, since that was the only event carrying the breakdown of output tokens. The number it found there counted the billed output tokens that were extended thinking. Introduced on May 27, 2026 without any beta header requirement, the value was returned as `usage.output_tokens_details.thinking_tokens`.